`claude mcp list` is the check that the Claude Code ROI guide (`claude_code_roi_full.md`) runs right after the Linear MCP server has been added with `claude mcp add`. The guide labels this step "Verify it's working". One more step follows the check: Claude Code has to be restarted to activate the Linear integration.

```bash
# Verify it's working
claude mcp list

# Restart Claude Code to activate the integration
```